Elicitation in MCP needs Claude Code version 2.1.76 or later, according to the version pins kept by the mcp-server-dev plugin in Anthropic's claude-plugins-official GitHub repository. The plugin records the claim as "Claude Code ≥2.1.76 for elicitation" and notes that it appears in `elicitation.md` (line 15) and `build-mcp-server/SKILL.md` (lines 43 and 76). Its last verification date is 2026-03.